Sessions with a virtual game master for tabletop role-players run for hours, and the conversation is cached. Each time Claude refuses a turn and the app passes it to a different model, the developer pays to cache the whole campaign again.

Fallback credit, a beta feature of Claude Platform (header `fallback-credit-2026-07-01`), addresses that cost. A refusal's `stop_details` can hold a `fallback_credit_token`. A retry on another model that sends this token in its `fallback_credit_token` parameter is billed at cache read prices, which differ by model, so the conversation is not paid into the cache twice.

Most retries redeem the token on the first try. Extra handling matters only when the API rejects a retry with a 400 error. The app then steps down to a simpler retry so that the players still get an answer.